A type foundry is giving Claude access to its font-build server for the first time, using a certificate authority (CA) of its own. Setup refuses it with `the CA that you supply is not usable`. The stated reason has nothing to do with lifetime, and meeting it takes a new CA.

For a Claude Enterprise MCP tunnel, any refusal other than the 90-day server certificate requirement follows one rule: add the new CA to the tunnel before you supply it. A tunnel holds two CAs at most, so if no install uses the refused CA, have an Owner revoke it before adding the new one.

Since this is the foundry's first install, the developer repeats **Your own CA** in the certificate setup for Helm or for Docker Compose, this time with the new CA.